**How an LLM judge grades RAG answers end to end**

Retrieval augmented generation (RAG) gives Claude passages from a knowledge base so that it can answer domain-specific questions. The Claude Cookbook guide "Retrieval augmented generation" (published July 2, 2024) measures such a system end to end by having a second model act as judge. In the recorded run, Claude 3 Haiku generated the answers and Claude 3.5 Sonnet judged them, so absolute numbers will differ on current models.

For every question the judge sees two texts: the Generated Answer from the pipeline and the Correct Answer, which is the reference. It compares them and replies in this shape, with `<is_correct>` set to true or false:

```xml
<content>
<explanation>...</explanation>
<is_correct>true</is_correct>
</content>
```

Substance decides the verdict, and wording does not. Different phrasing and extra detail are acceptable, provided that the answer contradicts nothing in the reference and leaves out nothing critical.

One passing case concerned pretraining. The reference said that pretrained LLMs first learn from unlabeled text and are not inherently good at following instructions or answering questions, whereas Claude has had additional training and fine-tuning, including RLHF, that makes it more capable at a variety of tasks. The Generated Answer kept that contrast and added remarks on interpretability and adaptability. Claude 3.5 Sonnet marked it true because the additions did not conflict with the core message.

A failing case shows the limit. There the reference named three key metrics: accuracy, cost and speed. The Generated Answer covered accuracy and speed and added F1 score, consistency, structure and bias/fairness, but it mentioned cost only briefly at the end instead of as a main criterion. The verdict was false.